Cleaning up federation rules on Claude Platform usually means finding a rule's `fdrl_` ID first and then retiring it. Workload Identity Federation (WIF) rules come back from the Admin API in pages shaped as a `data` array with a `next_page` cursor, and narrowing them to one issuer with `issuer_id` is optional. In Python, using an `org:admin` OAuth token, the lookup is `client.organization.federation.rules.list()` and the retirement is `client.organization.federation.rules.archive()`, whose returned rule shows `archived_at`.

```python
client = anthropic.Anthropic()

for rule in client.organization.federation.rules.list():
    print(f"{rule.id}: {rule.name}")

archived = client.organization.federation.rules.archive("fdrl_...")
print(f"id: {archived.id}")
print(f"archived_at: {archived.archived_at}")
```